Better concurrency for async Claude API requests is available by changing the HTTP backend, the library that carries the requests. Out of the box, the Anthropic Python SDK relies on `httpx2` for that role. The alternative it supports for improved async performance is `aiohttp`, and installing the package with the extra of the same name brings it in:

```bash
pip install "anthropic[aiohttp]"
```